**Worked example: how Vercel's d0 agent finds the right skill**

d0 is Vercel's internal data science agent, maintained by Chief of Software Andrew Qu. A skill here is a captured piece of know-how that the agent can recall later. According to Qu's interview with Anthropic, d0 went through phases built on sub agents and file systems, and the version served at the time of the interview ran on roughly 100 skills. They cover aggregation, customer metrics, product metrics and time series data.

**The request.** Someone in Vercel's Slack channel asks the agent for total user growth over the past month.

**The candidates.** Every scenario d0 handles is encoded as a skill. Qu's reasoning is that once the team has done something accurately, it can capture that work for the agent to recall. The agent therefore has about 100 options.

**The match.** Qu said being very descriptive in a skill's title and description matters a lot. Vercel will literally name a skill something like "aggregating product metrics month over month," and the user growth question usually gets mapped to the right skill.

**The model's part.** Vercel found Opus, specifically Opus 4.8, very good at matching intent to skills.

**The limits.** Qu described skill selection as something Vercel was still figuring out. The company had not yet reached a point where skills collide and one has to be removed, though he said he was sure it would get there eventually.

d0 belongs to a wider habit at Vercel. Questions such as how to do a migration, how to debug an on-call issue and how to match the design system all became skills, checked into mini repos dedicated to internal agent skills. Qu said that, anecdotally, this makes Vercel move a lot faster.